# How to list a Plugin's shares with curl

These steps call List Plugin Shares, the Plugins API endpoint that shows whom the owner of a member-owned Plugin has shared it with. The Plugins API works only for Claude Enterprise organizations that do not have HIPAA readiness enabled.

**1. Pick an accepted credential.** Use an Admin API key that carries `read:plugins` or `read:org_audit`. A Compliance Access Key with `read:compliance_org_data` also works, but that scope is honored only while the Compliance API is enabled. Put the key in `ANTHROPIC_API_KEY`.

**2. Set the Plugin ID.** The path needs the Plugin's ID, which starts with `plugin_`:

```bash
PLUGIN_ID=plugin_01JyHfbRkZvD1gW7oTqXc3Ne
```

**3. Send the request.**

```bash
curl https://api.anthropic.com/v1/organizations/plugins/$PLUGIN_ID/shares \
    -H 'anthropic-version: 2026-10-21' \
    -H "Authorization: Bearer $ANTHROPIC_API_KEY"
```

This call omits the beta header, so `anthropic-version` is mandatory. You may add `anthropic-beta: ce-plugins-2026-09-01`, which the endpoint accepts without requiring it.

**4. Fetch further pages.** The response contains a `data` array of shares and a `next_page` value that is either a string or null. With no `limit`, a page holds up to 20 items, and you can ask for anything from 1 to 100. When `next_page` is a string, pass it back as the `page` query parameter, which allows up to 2048 characters:

```bash
curl "https://api.anthropic.com/v1/organizations/plugins/$PLUGIN_ID/shares?page=page_MjAyNi0wOS0xNlQxNDowNTowOVo" \
    -H 'anthropic-version: 2026-10-21' \
    -H "Authorization: Bearer $ANTHROPIC_API_KEY"
```